A student who tutors maths on weekends has almost nothing to spend and wants to know whether getting online will cost her before she has a single new pupil.

With Instant Website by WeInc, a plugin in the Claude marketplace that builds a business site from a description, she can start without paying. The plugin needs a WeInc account, and she can create one free when Claude asks her to sign in. Making the site and putting it live on its weinc.app address is also free. The paid part is a domain of her own, which belongs to a paid WeInc plan. If a weinc.app link is enough for her flyers, the free account covers making and publishing the site.